**Letting Claude send the email, not just write it**

An executive assistant has Claude compose messages and propose meeting changes, then copies everything into Outlook and Teams herself. She asks IT whether Claude could be permitted to act on these directly.

In a third-party (3P) deployment of Claude Desktop, that decision belongs to the administrator. Version 1.19367.0 (2026-07-07) added the ability for administrators to grant Microsoft 365 write scopes through managed configuration. Write scopes are permissions to change or send things, and the release listed these:

- send mail
- edit calendars and files
- send Teams chat
- mailbox settings

For the assistant's work, the relevant ones are sending mail, editing calendars and files, and sending Teams chat. The administrator grants write scopes in the deployment's managed configuration.